**Q: I assumed Paytm Payment Gateway on the Claude marketplace lumps refunds and settlements into one tool. True?**

No, they have separate tools, two each. For refunds, Paytm Payment Gateway provides `fetch_refund_status` and `fetch_refunds`. For settlements, it provides `fetch_settlement_orders` and `fetch_settlements_by_date`. These four are part of the 12 tools on the Claude marketplace listing, all of which start with `fetch_`. The listing, which is for connecting a Paytm merchant account to Claude, also treats the two as separate tasks in its description: tracking refunds and reviewing settlement status each appear among the things a user can do through conversation.